Priya maintains a support bot that answers from her company's help articles, and she checks it by reading a hundred replies in a spreadsheet. The Claude Cookbook guide "Retrieval augmented generation" (published July 2, 2024) shows an automated alternative: an end-to-end evaluation in which a judge model compares each generated answer with a reference "Correct Answer". In the recorded run, Claude 3 Haiku generated the answers and Claude 3.5 Sonnet judged them. The judge returns its reasoning in `<explanation>` tags and a true or false verdict in `<is_correct>` tags, both wrapped in `<content>`:

```xml
<content>
<explanation>The Generated Answer is correct. Both answers convey the same key information...</explanation>
<is_correct>true</is_correct>
</content>
```

Priya can compute accuracy from the verdicts and read the explanations for failures. A full evaluation takes a while and may hit rate limits, depending on her usage tier.